# Checklist: rolling out `sshHostCommands` to a team in Claude Desktop

The `sshHostCommands` key gives Claude Desktop users a menu item that creates a remote machine with your tool and connects to it for Claude Code SSH sessions. This checklist applies to users who sign in to Desktop with a Claude account.

**Placement**
- Put the key on each computer, in Claude Code's mobile device management (MDM) policy or managed settings file. Server-managed settings don't work for it, because Desktop ignores the key there.
- Write the program's full path in `command`.
- Prepare two entries: one for Windows, one for macOS and Linux.

**Keys that interact with it**
- `sshHostAllowlist` limits SSH sessions to approved hosts. If you set it, it needs a pattern matching the hostname of every machine your command creates. Run `ssh -G <host>` on a user's computer, using a host that the command prints, and read the `hostname` line. Before Claude Desktop v18.35363.0, add a second pattern for the printed host without `user@`.
- `strictPluginOnlyCustomization` set to `["hooks"]` allows only your entries and turns off users' own. If the key already has an array, add `"hooks"` to it. Depending on your other managed sources, this can also stop Claude Code hooks from user, project, and local settings.
- `disableAllHooks` reaches further: disabling hooks with it turns off your `sshHostCommands` entries as well.

**Verification on a test computer**

Open the environment selector and look under **SSH** or **Other machines**.

| What you see | Meaning |
| - | - |
| An item such as **Create Dev box** | Users can create a machine and connect |
| A gray item | Hover to read the reason |
| Nothing | Check the key's location, that local sessions are on, that `sshHostAllowlist` isn't empty, and the version and account requirements for `sshHostCommands` |